**Stored history for Claude models with preserved thinking**

Stored history is your application's record of a Claude API conversation, and it has to cover both directions: the requests you sent and the responses you received. On a model with preserved thinking, that record is replayed exactly. Resuming is an ordinary next request in which `system`, `tools`, and the earlier `messages` hold the values they held before. If one of them differs, the thinking that follows the difference can become invalid, and the request then fails the prefix check and can get a 400 error.